**Q: I turned telemetry off in Claude Code, so I assume my auto mode sessions never get server-side review, since they can't pick up the rollout. Correct?**

No, not on recent versions. From Claude Code v2.1.282, a session on a direct connection to the Anthropic API that doesn't fetch feature flags asks the server for review by default. Turning telemetry off is one example of what stops a session from fetching feature flags. This holds in any kind of session, so it covers interactive terminal, `-p`, Agent SDK, VS Code extension, and desktop app sessions.

Asking the server means that Claude Code has auto mode's actions checked as part of the session's model requests, in place of sending its own classifier requests.